**Plugin sources hosted outside GitHub during validation**

A marketplace may point to a plugin whose source lives somewhere other than GitHub. When a Claude Enterprise organization validates that marketplace with the Plugins API, through either `validate_archive` or `validate_repository`, that source is never retrieved, and checking the plugin is deferred until a real synchronization runs. The validation report usually flags the gap with a warning on the plugin, coded `marketplace_validate_source_not_checked`.